**`json.JSONDecodeError` in fine-grained tool streaming**

`json.JSONDecodeError` is the exception that Python code catches when it parses tool input gathered through fine-grained tool streaming in the Claude Messages API. That feature, enabled by setting `eager_input_streaming` to `true` on a user-defined tool, streams input without server-side validation. The accumulated string is not guaranteed to be valid JSON, so the parse must be guarded. Below, `raw_input` is the concatenation of a tool call's `partial_json` fragments.

```python
import json

try:
    parsed = json.loads(raw_input)
except json.JSONDecodeError:
    print(f"Invalid tool input: {raw_input}")
else:
    print(f"Tool input: {parsed}")
```